`toolConfig.askUserQuestion.previewFormat` configures the content format of the `preview` field on the options of the AskUserQuestion tool. It takes `'markdown'` or `'html'`, and the Claude Agent SDK for TypeScript added it in version 0.2.69. That release also exposed the `preview` field and the `annotations` output in the public SDK types.

```ts
toolConfig: { askUserQuestion: { previewFormat: 'html' } }
```